The finance lead of a small nonprofit is asked to approve an AI project. The developer's plan has several AI agents working together on each donor inquiry, and she worries about the running cost.

One number in Anthropic's "Building Effective AI Agents" guide speaks to her concern: multi-agent systems use roughly 10-15x more tokens than single agents. Tokens measure how much text the models work through, and the guide links using fewer tokens to cheaper operation.

When budget or tokens are limited, the guide recommends single agents or carefully designed parallel workflows, in which agents run at the same time and work independently. It also says to do the math on expected volume before committing to complex architectures. She can ask for the token use of a single-agent version, multiply it by expected inquiries, and compare that total with one roughly 10-15x larger.